Claude Fable 5.2's thinking blocks are unreadable to Claude Opus 5. When a conversation falls back from `claude-fable-5-2` to `claude-opus-5`, the API removes those blocks before they reach the model. The request still succeeds and the removed blocks aren't billed, but every turn after the switch proceeds without Claude Fable 5.2's reasoning. The reverse move loses nothing, since Claude Fable 5.2 reads blocks that Claude Opus 5 wrote.